**`cost.list` grouped by model, cost type, and token type (Python SDK)**

`client.beta.organization.analytics.cost.list` queries the cost endpoint of Claude Platform's beta Usage and Cost Analytics API. With the grouping below, each model gets five rows whose cost type is `tokens`, one per token type such as `cache_read_input_tokens`. Each model also gets a row for `web_search`, one for `code_execution`, and one for `session_usage`.

```python
import anthropic

client = anthropic.Anthropic()

rows = client.beta.organization.analytics.cost.list(
    starting_at="2026-09-01T00:00:00Z",
    ending_at="2026-10-01T00:00:00Z",
    group_by=["model", "cost_type", "token_type"],
)

for row in rows:
    print(
        f"{row.group.model} {row.group.cost_type} {row.group.token_type}: {row.cost.amount}"
    )
```